# Test plan: error cases to mock for a Claude Compliance API client

A client for the Claude Compliance API needs fixtures for bad and missing IDs. The cases below give the status and message to mock. Every 404 here has the type `not_found_error`. Assertions should rest on the status code and `error.type`, which are part of the API contract, because message strings might be reworded over time.

| Request | Condition | Mocked response |
| --- | --- | --- |
| `GET /v1/compliance/apps/sessions/local/{session_id}` | No readable session matches | 404 `Local session not found.` |
| `GET /v1/compliance/apps/sessions/local/{session_id}/messages` | No readable session matches | 404 `Local session not found.` |
| Either local endpoint above | ID is not a well-formed `clls_` identifier | 400 Bad Request |
| `GET /v1/compliance/apps/sessions/remote/{session_id}/messages` | ID is not a well-formed `cse_` identifier | 400 Bad Request |
| Project detail, attachments, or collaborators | Project missing or deleted | 404 `No project is found with the provided id.` |
| `DELETE /v1/compliance/apps/projects/{project_id}` | Project missing or deleted | 404 `No project found with provided id, or it has already been deleted.` |
| Document content or metadata | Document missing or deleted | 404 `No project document found with the provided id.` |
| `DELETE /v1/compliance/apps/projects/documents/{document_id}` | Document missing or deleted | 404 `No project document found with the provided id, or it has already been deleted.` |

Local sessions run on users' machines, and remote sessions run in the cloud. Two further tests guard against wrong conclusions. One checks that a project 404 is never stored as a confirmed deletion, since the API doesn't return every project in the new projects experience and a live project can produce the same error. The other checks that the document fixtures use only text project document IDs (`claude_proj_doc_...`), because those messages do not apply to project files.